The usage dashboard of an internal DevOps helper counts how often Claude calls each Java function. All four counters read zero. The dashboard keys were typed from memory as `getWeather`, `parse_JSON`, `my_j_s_o_n_parser` and `s3_upload`.

None of those match the tool names that the Anthropic Java SDK derives from tool classes. The SDK converts the simple class name from camel case to snake case. Every letter ends up lowercase, and the neighbors of each uppercase letter determine whether an underscore is placed in front of it. The correct keys are these:

- `GetWeather` is called as `get_weather`.
- `ParseJSON` is called as `parse_json`.
- `MyJSONParser` is called as `my_json_parser`.
- `S3Upload` is called as `s3upload`, with no underscore after the digit.

These are the strings that Claude's tool calls carry and that `toolUseBlock.name()` returns, unless a class sets another name with `@JsonTypeName`.